Every Monday a part-time bookkeeper for a tea shop opens the bank statement beside the shop's unpaid Horoshop (Хорошоп) orders and matches them line by line. He would like help with the matching.

Store Manager for Horoshop by MakeBox, a plugin in the Claude marketplace, has a skill named check-payments for this chore. Its listing says the skill compares a bank statement, or a list of payments from the seller, with unpaid Horoshop orders and marks the confirmed ones as paid after approval. The bookkeeper supplies the statement or the list and uses a trigger phrase, meaning a wording the skill is meant for, such as "check payments" or "звір оплати". Only confirmed orders are marked as paid, and the marking takes place after approval has been given.